**`claude self-hosted-runner --configure-git`**

`claude self-hosted-runner --configure-git` was improved in Claude Code 2.1.257 to also enable git push negotiation. The benefit shows up on the first push of a new branch from a stale clone, which then uploads only the new commits instead of the whole tree.

```bash
claude self-hosted-runner --configure-git
```